Devon administers laptops for forty engineers. His current routine is a chat message with a proxy URL and a key, which each person pastes into a terminal by hand, often with typos. He wants new hires to open Claude Code and have it simply work.

The company's proxy is an LLM gateway, the service an organization runs between Claude Code and the model provider. Administrators don't have to rely on hand-copied values: they can distribute the gateway address and credential through managed settings, through device management, or through an `apiKeyHelper`. Claude Code picks the values up at startup.

After the rollout, an engineer can check the result by starting `claude` and running `/status`. The `Anthropic base URL` line appears only when a gateway address is set, and an `Auth token` or `API key` line shows the active credential.